Whether `max_uses`, `max_tokens` and caching options can be set on an advisor (the model consulted for strategic guidance during generation) depends on the API. A Messages API request can supply them on the beta `advisor_20260301` tool. A Claude Managed Agents session has no equivalent, because all three are absent from its configuration point, also in beta: the `advisor` setting of the agent's `multiagent` block.